**The 102,400-byte limit on memory text**

The text of a memory, a UTF-8 document in a memory store, has a maximum size of 100 kB (102,400 bytes). A Terraform configuration using the Anthropic provider receives that text only when the response does not use `view=basic`; under `basic` the value is `null`. The text is exposed through the read-only `content` attribute of the `anthropic_beta_memory` data source.

```hcl
view = "full" # content is included
```